The artifact style guide in Anthropic's small-business plugin has a currency rule: every amount shown on a page carries the ISO currency code of the business, written like `GBP 1,240` or `AUD 18,400`. Skills read the code from the `## Business context` block, the plugin's stored profile of the business, following `shared/currency-and-locale.md`. The `USD` figures in the guide's own examples only show the shape of an amount and do not set a default currency.